**The SignalWire plugin in the Claude marketplace**

SignalWire is one of the plugins listed in the Claude marketplace, at claude.com/marketplace/plugins/signalwire. Its purpose is building applications on SignalWire, and the listing names four kinds of application: voice, messaging, video, and AI agent applications.

The listing describes the plugin in a single sentence: "Build SignalWire voice, messaging, video, and AI agent applications: SWML call flows, REST APIs, the Server and Browser SDKs, SWAIG functions, and debugging, with production patterns and the traps to avoid."

That sentence has three parts. The first says what gets built, which is the four application types. The second, after the colon, lists five technical subjects that the plugin covers:

1. SWML call flows
2. REST APIs
3. The Server and Browser SDKs (software development kits)
4. SWAIG functions
5. Debugging

Two of the names in this list are paired with a particular kind of work: SWML appears with call flows, and SWAIG appears with functions. The SDK entry covers two kits, one called Server and the other called Browser. Debugging closes the list as a subject in its own right.

The third part of the sentence concerns the kind of guidance that accompanies these subjects. According to the listing, the plugin comes with production patterns for SignalWire applications, and it also addresses the traps to avoid when building them.